**Q: `budget_tokens` in a Claude Haiku 5.5 request. Ignored, or an actual failure?**

It is an actual failure. The `budget_tokens` setting belongs to manual extended thinking, and Claude Haiku 5.5 answers manual extended thinking with an error. This is a breaking change from Claude Haiku 4.5, so code carried over from that model has to be edited.

Remove `budget_tokens` and move to adaptive thinking, in which Claude Haiku 5.5 determines for itself when to think and how much. Adaptive thinking is on by default for this model. If you still want influence over speed and cost, the optional `effort` parameter trades those against response quality.